**Desktop app, registered as a public client. Which parts of Sign in with Claude run locally?**

All of them. A desktop, CLI or mobile app that runs Sign in with Claude (beta) on the device always handles the start and the callback itself. It creates and stores `state`, `nonce` and the PKCE code verifier, opens the authorization URL in a browser, receives the callback, and checks `state` and `iss`.

The client type decides where the rest happens. A public client, which has no client assertion, also does the remaining three steps in the app: exchanging the code for an ID token, validating that token, and creating or linking the user's account. A confidential client sends those three steps to its back end.